**A five-minute pause or a thousand key presses**

Nothing in the Claude SDK's computer toolset (beta, Python and TypeScript) stops a call from asking for an enormous number of key presses, an extreme scroll, or a pause of several minutes: `repeat`, `scroll_amount` and `duration` are unlimited on the SDK side. The desktop driver you write has to turn such input away, along with points that fall outside the screenshot. Quietly shifting a value into range is the wrong fix; a moved point, for instance, clicks somewhere Claude didn't choose. Raise `ToolError` in Python, or throw it in TypeScript. The 60 below is a limit you pick yourself.

```python
from anthropic.tools import ToolError

def check_duration(duration: float) -> None:
    if duration > 60:
        raise ToolError(f"duration {duration} is too long")
```